Employees with questions about an investment firm's compliance manual can get answers that come with cited sources. They do not need a separate tool for this: Anthropic's guide "The AI investment firm" says the same Claude assistant that tells them the outcome of a trade pre-clearance request can answer these policy questions too.